**Asking Claude Tag for a channel's triggers**

A question about triggers, asked in the channel, makes Claude Tag list that channel's standing work: its scheduled jobs and watches. Anyone in the channel can ask:

```text
@Claude what triggers do you have set up in this channel?
```

After Claude replies with the list, anyone in the channel can also ask it to disable one of the items.